A developer at a robotics startup wants to reproduce from a terminal the step that marks a queued sandbox job as received, using her Anthropic API key. She is unsure what to put in the request body.

Nothing goes there. Acknowledge Work, a beta Claude API endpoint for self-hosted environments, is a POST with no body; the environment and work item are named in the URL.

```bash
curl https://api.anthropic.com/v1/environments/$ENVIRONMENT_ID/work/$WORK_ID/ack \
    -X POST \
    -H 'Content-Length: 0' \
    -H 'anthropic-version: 2026-10-21' \
    -H 'anthropic-beta: managed-agents-2026-04-01' \
    -H "Authorization: Bearer $ANTHROPIC_API_KEY"
```

The key travels as a bearer token, and the beta header value is `managed-agents-2026-04-01`. The call moves the work item from `queued` to `starting` and removes it from the queue. In everyday operation the pre-built environment worker in the SDKs and CLI does this automatically, so a manual call is not required.